A file name ending in `.test.ts` or `.test.tsx` is what gets a file picked up as a test for a Claude Code mod, meaning a plugin whose code registers event handlers. All such files under the mod's directory are run, and a failing test makes the run finish with exit status 1, which a script can check. The runner that follows these rules is the shell command `claude plugin test`.

```bash
claude plugin test [directory]
```